Can your team open a stored prompt and its response in your bucket and read them? Yes, if the copy is a Transcript, which exists for that purpose. Prompts and responses also reach the bucket in a second form, encrypted in Anthropic's format and accompanied by model reasoning, and that form is named Sealed Safety Data. Enterprise Frontier Safeguards (EFS, in beta) defines three categories for customer-owned storage, and these two are the ones with prompt and response content.